An architect at a calendar-scheduling company is comparing OAuth servers for an MCP integration. One candidate demands a client secret on every token request, and another validates incoming JWTs without exposing their contents. The goal is for agents in Claude Managed Agents to obtain tokens under their own identity.

That flow uses workload authorization grants, in beta and available by request. A grant is a short-lived JWT identifying an agent and its organization. The authorization server has to meet two conditions:

- It accepts JWT bearer token requests, as defined in RFC 7523, with no client authentication. Anthropic sends neither a client ID nor a secret.
- It lets the team inspect the JWT's header and claims, since verification covers values such as `typ`, `iss` and `jti`.

As configured, each candidate misses one condition.